Changes to network access for code execution and changes to the code execution domain allowlist are logged under separate types in the Claude Compliance API, and their values have different shapes. An allowlist edit shows the earlier and later lists as string arrays (or null) under `code_execution_domain_allowlist_changed`. A change to network access itself shows booleans (or null) under `code_execution_network_egress_enabled`. Either one arrives through `GET /v1/compliance/activities` as an `updates` entry of a `ClaudeOrganizationSettingsUpdated` activity, for example:

```json
{
  "type": "code_execution_network_egress_enabled",
  "current_value": true,
  "previous_value": false
}
```